**Which status code means "spending cap reached" on the Claude API? I want one alert for it.**

One code won't cover it, because the status depends on which cap was reached:

- A spend limit that you set yourself on an organization or workspace returns a 400.
- The monthly spend cap of your organization's usage tier returns a 429 `rate_limit_error`.
- A spend limit on the Claude Code workspace is the exception among limits you set: it can return a 429 instead of a 400.

Neither status is exclusive to spending. A 400 also covers problems with a request's format or content, and a 429 also covers ordinary rate limits. The alert therefore has to watch both statuses and look past the number. For a 429, the error code tells the tier's spend cap from a rate limit.